The "next question" button in a trivia-night hosting tool never unlocks. Its code compares the end-of-turn reason directly to the text `end_turn`, and the comparison fails each time.

In Claude Managed Agents (beta header `anthropic-beta: managed-agents-2026-04-01`), `stop_reason` on the idle event is an object with a `type` field rather than a plain string. A simple turn on the SSE stream at `/v1/sessions/$SESSION_ID/events/stream` arrives in three steps:

```
event: session.status_running
data: {"type":"session.status_running","id":"sevt_...","processed_at":"..."}

event: agent.message
data: {"type":"agent.message","id":"sevt_...","content":[{"type":"text","text":"I'll review..."}],"processed_at":"..."}

event: session.status_idle
data: {"type":"session.status_idle","id":"sevt_...","stop_reason":{"type":"end_turn"},"processed_at":"..."}
```

The session reports that it is running, the agent's words come in the `content` blocks of `agent.message`, and `session.status_idle` closes the turn. The button logic should read `type` inside `stop_reason`. On `requires_action` the button stays locked, since the agent is unfinished and the session is waiting on the client.